When an app needs a lightweight check to run ahead of flows that are sensitive to authentication, a tool that needs no OAuth credentials can fill that slot. The probe-sdk skill reference of the Zoom plugin, a partner-built Claude plugin kept in anthropics/knowledge-work-plugins, names Zoom's Probe SDK as suited to this preflight role, and it ties that suitability directly to the absence of any OAuth credential requirement.